A computer science student has a free evening and a laptop, and wants to know what to install and type before she can watch Claude work in a web browser. Anthropic's browser-use-demo quickstart has three prerequisites: Docker, Docker Compose and an Anthropic API key. With those ready, setup takes two steps. She first clones the claude-quickstarts repository and moves into the demo's directory:

```bash
git clone https://github.com/anthropics/claude-quickstarts.git
cd claude-quickstarts/browser-use-demo
```

Next she configures the environment by copying the example file:

```bash
cp .env.example .env
```

She then edits the new `.env` file and adds her `ANTHROPIC_API_KEY`. Docker and Docker Compose are needed because the demo is containerized and is started through Docker Compose.